A BI developer joins Claude-in-Slack usage to her table of claude.ai accounts, and the join matches nothing. She is using the legacy Claude Enterprise report `GET /v1/organizations/analytics/user_usage_report` (scope `read:analytics`), whose `claude_tag_user_id` field identifies the member that Claude Tag (Claude in Slack) usage is attributed to. It holds a Slack user ID such as `U0123ABCDEF`, not a claude.ai user ID, so she must join on Slack IDs.

The field is populated only with `group_by[]=claude_tag_user_id`, and it cannot be combined with `group_by[]=rbac_group_id` or the `rbac_group_ids[]` filter. It is null for usage that is not Claude Tag and for Claude Tag usage not attributed to a single user, for example `monitoring`, and `proactive` usage that Claude initiated. Per-user rows can therefore sum to less than the Claude Tag total. This report omits Claude Tag usage in Slack channels, and new integrations should use `GET /v1/organizations/analytics/usage`.